**Minimal Helm values for mirrored MCP tunnel images?**

*Claude Enterprise MCP tunnel stack, Helm chart, images already copied by digest into our registry. What do I override?*

Three things. List your pull Secret under `imagePullSecrets`, then override `repository` for each of the two images:

```yaml
gateway:
  image:
    repository: <your first copy>
tunnel:
  client:
    image:
      repository: <your second copy>
```

Set nothing else under those image keys, so that the digests built into the chart apply to your copies. One case differs: images that you built yourself for a forward proxy also need `digest` set.

If `values.yaml` already has `gateway` or `tunnel`, merge these lines into the existing block. Helm keeps only the last block of a repeated key and gives no warning.